On her second week as an office manager at an architecture studio, Hye-jin reads a note from a colleague: "Claude for Work, DPA with SCCs, already covered." She doesn't know either abbreviation and can't tell whether the note describes one thing or two unrelated ones.

DPA stands for Data Processing Addendum. SCCs stands for Standard Contractual Clauses. The two are linked, because Anthropic's DPA comes with the SCCs. For commercial products such as Claude for Work and the Claude API, that addendum is automatically part of Anthropic's Commercial Terms of Service, and accepting those terms accepts the DPA too.

Her colleague's shorthand therefore means that the studio accepted the Commercial Terms, and with them the Data Processing Addendum and its Standard Contractual Clauses. Any use of Claude through a third-party platform follows that platform's terms of service.